The `create` method under `client.organization.plugins.versions` in the Anthropic Python SDK adds a version to a plugin through the Claude Enterprise Plugins API. Its first positional argument is the plugin ID, `files` takes a list holding the open archive, and `release_notes` takes a string. The key needs the `write:plugins` scope.

```python
import anthropic

client = anthropic.Anthropic()

with open("dist/sales-toolkit.zip", "rb") as archive:
    version = client.organization.plugins.versions.create(
        "plugin_01Hq3vX8kZcN2mB7pR4tY9wL",
        files=[archive],
        release_notes="Adds the call-prep command.",
    )

print(version.id, version.manifest_version)
```